A team lead, Ingrid, has been asked to review the directions a colleague wrote for Claude and wants a short list to review them against. The directions sit in `SKILL.md`, the main file of a skill. Anthropic's "The Complete Guide to Building Skills for Claude" lists four best practices for writing skill instructions.

The first is to be specific and actionable, for example by giving an exact command. The second is to include error handling, such as numbered steps for a failed connection. The third is to reference bundled resources clearly, so that a file like `references/api-patterns.md` is named along with its contents. The fourth is to use progressive disclosure, which means keeping `SKILL.md` focused on core instructions and moving detailed documentation to `references/` with a link.

Ingrid reads the draft four times, once for each practice.